**Moving a web restriction from a request to an agent**

A team that already limits Claude's web access in Messages API calls, and now builds an agent with Claude Managed Agents (beta header `managed-agents-2026-04-01`), keeps the field names but changes where they live. The restriction that sat on the `web_search` or `web_fetch` tool of each request moves to the agent toolset. The team should also count its domains, since a Managed Agents list holds 64 at most. In both products the fields are called `allowed_domains` and `blocked_domains`.